Election night is the busiest evening of the year for a newsroom's live-blog summarizer. The publisher has a capacity commitment with Anthropic for Claude Haiku 4.5, and the engineering lead assumes that it carries over when the model ID becomes `claude-haiku-5-5`.

The commitment is Priority Tier, and Priority Tier is not supported on Claude Haiku 5.5. An organization with a Priority Tier commitment on Claude Haiku 4.5 has to plan capacity separately when it migrates.

This point sits outside the code changes in the migration checklist, so editing requests and passing tests will not settle it. The newsroom should work out its capacity plan before shifting peak traffic. Anthropic's model deprecations page shows how long Claude Haiku 4.5 stays available, which helps with choosing the date.